Samuel, a real estate agent, has three wishes for Claude. It should always know he works in residential sales, it should have the details of one large development he is marketing, and it should write listing descriptions in a set format. He is not sure which setting handles which.

Claude's personalization features map onto his wishes one to one:

- Profile instructions, also called Instructions for Claude, are account-wide and affect all interactions. His line of work goes here.
- Project instructions give guidance or context for one particular project. The development's details go here, and they apply only to chats in that project.
- Skills customize how Claude formats and delivers its responses. The listing format goes here.